**Decision guide: when tax-season-organizer assumes, asks or fetches**

An estimate of quarterly tax often starts with missing information. The tax-season-organizer skill, from Anthropic's Small Business plugin, tells Claude to handle three kinds of gap in three different ways.

**Has the owner named the business type?**
- If not, assume a sole proprietor, and always state that assumption.
- For a sole proprietor or single-member LLC, income goes on Schedule C and into the personal 1040, and self-employment (SE) tax is owed.
- For a partnership or multi-member LLC, income passes through Schedule K-1 to the personal 1040, with SE tax on earned income.
- For an S-corporation, W-2 wages and K-1 distributions flow to the 1040.
- For a C-corporation, there is a separate corporate return, and payroll taxes apply in place of SE tax.

**Does income arrive evenly through the year?**
- Ask the owner once. Straight-line annualizing, which projects year-to-date (YTD) profit across twelve months, assumes the rest of the year will look like the part already earned.
- If the year is uneven, as in a seasonal business, that projection is wrong. Use the owner's own sense of the full year and label it "owner estimate, not projected from YTD."

**Is a figure needed for a tax year other than 2025?**
- The skill's built-in numbers are 2025 figures. If the current-year figure can be fetched from IRS.gov or a published IRS revenue procedure, use it, and cite both its origin and the date it was fetched.
- If it cannot be fetched, ask the owner. Guessing is ruled out, and the skill gives its reason: "A bracket table invented from memory looks exactly like a real one on the page."